**How do I make tool inputs match my schema?**

*I've run agents on the Claude API for a while and handle malformed calls after the fact by returning error results. Is there a setting that makes the arguments conform in the first place?*

Yes, the feature is called strict tool use. Turn it on by adding `strict: true` to your tool definitions, and Claude's tool inputs follow your schema. The input in question is the `input` object in each `tool_use` block, and the schema is the tool's `input_schema`. Note where the flag lives: it belongs on the tool definition, not on the `tool_result` block. A tool can still throw while running, so keep returning `is_error: true` for execution failures such as network errors.